**What does Charm Industrial actually sell, and who buys it?**

The product is carbon removal credits. A carbon removal credit is a verified certificate, and each one represents one ton of CO₂ that has been permanently removed from the atmosphere. Charm Industrial sells these credits to companies that are seeking to offset their emissions. Anthropic's case study on Charm Industrial, a company that uses Claude in its operations, names Stripe, JP Morgan and Google among the customers that rely on the credits.